**Q: Since our burden rate is commercially sensitive, I assume the quoting skill in Claude for Manufacturing keeps it off every document it produces. Is that right?**

That is only partly so. The quote-build skill treats rate sensitivity as a matter of storage and audience, not secrecy from the skill itself. The burden rate is multiplied by hours and shown on the internal cost-basis sheet, because an estimator needs that derivation to defend the quote. The limits apply elsewhere: the rate never appears on the customer-facing quote, and Claude is instructed never to restate it in conversation unprompted. If the rate needs mentioning at all, it is confirmed by name and not by value.